**Rising Academies: a timeline**

This sequence follows Anthropic's customer case study of Rising Academies.

**2014.** The organization was founded in Sierra Leone. It aims to improve learning outcomes where the need is greatest, through a blend of high-tech and low-tech learning solutions.

**The years before the case study.** Rising Academies developed tools around basic smartphones and WhatsApp. By its own account, conventional edtech that depends on laptops and reliable high-speed internet reaches less than 5% of students in the regions it serves. Shabnam Aggarwal, its Chief Technology Officer, said the approach "meets families where they are" because the technology is already part of daily life.

**At the time of the case study.** Rising Academies worked with 1,000 schools across Africa, and its programs supported more than 300,000 students. Its two Claude-based tools, the student math tutor Rori and the teacher support system Tari, had reached over 150,000 students across Sub-Saharan Africa. Many students used Rori in Ghana, Sierra Leone, Nigeria, Kenya and Rwanda, and teachers had 24/7 access to curriculum support and subject matter expertise.

**In progress then.** Rori was being extended to more countries, and open-ended lessons beyond the core curriculum were under development.

**Envisioned or planned.** Product Manager Owen Henkel pictured group chats in which Rori takes part as one member alongside multiple students. Planned innovations covered voice interfaces to remove reading constraints, indigenous language support, and visual classroom analysis based on uploaded photos of classroom activity. Henkel said a teacher could speak in their native language and get answers in English.